**Q: Our identity provider hands out certificates, not client secrets. I assumed that ruled out connecting it to the Claude apps gateway. Is that still true?**

No. Claude Code 2.1.284, released September 28, 2026, added certificate client authentication between the Claude apps gateway and its identity provider. The method is named `private_key_jwt`, and it was added for exactly your case: identity providers that issue certificate credentials instead of client secrets. The feature concerns the link between the gateway and the identity provider, meaning how the gateway authenticates itself as a client. If your provider gives you a certificate credential, `private_key_jwt` is the authentication method to use for the Claude apps gateway.